Tomás maintains a language-tutoring app whose lessons run as Zoom Video SDK sessions. He wants a QoS summary for the users in one lesson, and the paths he found for meetings and webinars don't take a session identifier.

The Zoom QSS API covers his case with a different operation. As listed in the QSS reference of the partner-built Zoom plugin for Claude (anthropics/knowledge-work-plugins), "List session users QoS Summary" is this request:

```
GET /videosdk/sessions/{sessionId}/users/qos_summary
```

The path begins with `/videosdk/sessions/` instead of `/metrics/`, and it says `users` where the meeting and webinar paths say `participants`. It is the only operation under the Video SDK Sessions tag, and its operation ID is `sessionUsersQOSSummary`. Tomás fills in `{sessionId}` and sends the request to the base URL `https://api.zoom.us/v2`.